`mcpPersistentAlwaysAllowEnabled`, the Claude Desktop on 3P (third-party) key for persistent "Always allow" approvals of MCP tools, also affects live artifacts and the built-in browser when it is off. Live artifacts then ask at each call, unless the organization provides the server and sets the tool to `allow`. In the built-in browser, Claude opens a saved private-network site without asking, but it asks before it reads or acts there.